A machine learning operations specialist runs his team's Claude workloads through Google Cloud (Anthropic managed). He wants to see whether trace deliveries to their monitoring collector are succeeding, and he is unsure which address and credential apply there.

The beta endpoint Retrieve a Telemetry Destination reads the configuration, state, and most recent delivery results of a destination, meaning an OTLP/HTTP endpoint that receives OpenTelemetry spans. On Google Cloud (Anthropic managed), the request goes to `claude.googleapis.com` and authenticates with a gcloud access token sent as a bearer token.

```bash
curl https://claude.googleapis.com/v1/projects/$ANTHROPIC_GOOGLE_CLOUD_PROJECT/locations/global/claudeOrganization/invoke/v1/organizations/telemetry_destinations/$DESTINATION_ID \
    -H 'anthropic-version: 2026-10-21' \
    -H "Authorization: Bearer $(gcloud auth application-default print-access-token)"
```

He sets `ANTHROPIC_GOOGLE_CLOUD_PROJECT` to his project and `DESTINATION_ID` to the `tdst_...` ID. The URL uses the `global` location and places the usual `/v1/organizations/telemetry_destinations/` path after `claudeOrganization/invoke`.